**Handling an unknown document ID in an MCP tool**

A tool that looks up documents can be called with an ID that does not exist, such as one missing from the server's `docs` dictionary. In code written for version 1 of the MCP Python SDK, where `mcp` is a `FastMCP` server, the function tests for that case first and raises an exception:

```python
@mcp.tool(
    name="read_doc_contents",
    description="Read the contents of a document and return it as a string."
)
def read_document(
    doc_id: str = Field(description="Id of the document to read")
):
    if doc_id not in docs:
        raise ValueError(f"Doc with id {doc_id} not found")

    return docs[doc_id]
```

A valid ID reaches `return docs[doc_id]`, while an invalid one stops at the `ValueError`.